**Q: I turn off an MCP server mid-session with `toggleMcpServer()` in the TypeScript Agent SDK, but its tools still show up. Shouldn't they disappear?**

Disabling a server normally disconnects it and removes its tools from the session. For two kinds of server, this depends on your Claude Code version:

- **A stdio, SSE, or HTTP server added mid-session with `setMcpServers()`:** removing its tools requires Claude Code v2.1.285 or later.
- **An in-process server created with `createSdkMcpServer()`:** disconnecting it and removing its tools requires Claude Code v2.1.286 or later. This holds whether you passed it in `mcpServers` or added it with `setMcpServers()`.

The SDK's patch number tracks the Claude Code binary it bundles, so with the bundled binary you need SDK v0.3.285 or later for the first case and v0.3.286 or later for the second.